**I'm new to Claude Code hooks. I assumed the input to a Stop hook says nothing about background work. Is that right?**

Not since Claude Code 2.1.145. That version added two fields to the input that Stop and SubagentStop hooks receive: `background_tasks` and `session_crons`. Both hook events get both fields.

The same release enriched another input that scripts read. The JSON passed to a status line command now includes GitHub repo and PR information. That addition is conditional: the repo and PR details appear only when Claude Code detects them, so a status line script should not count on them always being present.